**Q: I'm new to CircleCI. What does Smarter Testing do, and does it really speed anything up?**

Smarter Testing is CircleCI's name for predictive test selection: it runs only the tests that are new or impacted. According to Anthropic's CircleCI case study, customers using the feature saw a 75% reduction in average test run time. The same case study reports that Smarter Testing cut time-to-feedback by an average of 75% and by up to 97%. The 97% figure is the upper end of what was reported, while 75% is the average, and the test run time reduction applies to customers who use Smarter Testing.